**How the Sentry triage quickstart is scheduled**

The Sentry triage quickstart for Claude Managed Agents (`managed-agents/sentry` in anthropics/claude-quickstarts) leaves no host process running. Two things that might otherwise need one, the cron schedule and the refreshable Sentry OAuth credential, both live on Anthropic's platform. The schedule is this cron expression:

```
0 9 * * 1-5
```

It fires on weekday mornings at 9 AM Eastern. Each firing triggers a deployment, and the deployment starts a Managed Agents session in which the triage agent runs.